**I'm building a little support bot and heard about threads in Anthropic's TypeScript SDK. What's the basic shape, and can it use tools?**

A message thread (beta) holds the conversation on the server. Create it once with the model, token limit and system prompt, then call `send()` with only the new message on each turn:

```ts
const thread = client.beta.messages.thread({
  model: 'claude-sonnet-5-6',
  max_tokens: 1024,
  system: 'You are a support agent for Acme.',
});

const first = await thread.send({ role: 'user', content: "My order #4821 hasn't arrived." });
const second = await thread.send({ role: 'user', content: "It's been two weeks." });
```

The second call doesn't repeat the first message, because the thread already has it. For tools, `thread.toolRunner()` runs the tool loop over this same thread.